**Q: How many tools in Botify MCP? Which are Google-related?**

A: Botify MCP, the Claude marketplace plugin that brings Botify's GEO and SEO data into Claude, lists 24 tools. Seven of them have names that begin with `google_`:

- `google_ads_keyword_suggestions`
- `google_ai_mode`
- `google_knowledge_graph`
- `google_people_also_ask`
- `google_serp`
- `google_trends`
- `google_url_inspection`

The marketplace listing gives these tools by name only, without a description or parameters for each one. The other 17 of the 24 tools are five whose names start with `html_`, four whose names start with `batch_`, and eight more, such as `action_board` and `knowledge`.